**Checking a self-hosted Agent Proxy secret value**

A secret value stored for Claude Code's self-hosted Agent Proxy should be checked without printing it. Run the check as the proxy's account and look at the value's size. For a private key, which is stored as base64-encoded PEM text, decode it and pass it to OpenSSL with this command, where `<file>` holds the stored value:

```bash
base64 -d <file> | openssl pkey -noout -passin pass:
```